**Q: Our MDM profile for Claude Desktop sets only `disableAutoUpdates`. After an update, other user and server values started applying. Why?**

Claude Desktop v18.19841.1 (2026-12-01) narrowed what such a profile overrides. App-behavior keys include `disableAutoUpdates`, `egressProxyUrl` and `disableWslSessions`. From that release, an MDM (device management) profile that set only app-behavior keys overrode user and server values only for the keys it names and for the keys that could undo them. Other user and server values applied from the first launch of that version.

To enforce another app-behavior key, set it in the profile. Watch for blank entries too: a key that the profile names with an empty or unreadable value also overrides user and server values for that key.